A research director sees that different ways of estimating a company's worth gave different answers. He wants one place that lines them up and shows how much each counted.

That is the valuation summary in Phase D of Task 5 (Report Assembly), from the initiating-coverage skill in the equity-research plugin of Anthropic's financial-services repository. Claude is told to insert the valuation football field chart, `task4_charts/chart_32_valuation_football_field.png`, at 6.5 inches wide; it is marked mandatory. Claude then reads the model's Valuation Summary tab with the XLSX skill and extracts the valuation methods: DCF (discounted cash flow), Comps (comparable companies) and, if applicable, Precedent Transactions. The resulting Word table has six columns: Method, Low Case, Base Case, High Case, Weight and Weighted Value.